To browse the twenty backdrop themes of the Theme examples plugin for Claude Code desktop, a user has two commands, and each sorts the themes by light or dark window. The names alone come from `/custom-theme list`, while a card with a preview button comes from `/custom-theme`. For someone using only the keyboard, pressing Escape leaves that card open. It goes away through its close button or when a theme is chosen on it, and focus does not go back to the prompt field when it is closed.